`project` (environment variable `ANTHROPIC_GOOGLE_CLOUD_PROJECT`) is an argument of the Python `AnthropicGoogleCloud` client, needed only when the base URL is derived. It may be omitted. The client then takes it from an explicit `credentials=` object that exposes one, such as a service-account credential's `project_id`, or back-fills it lazily on the first request from the project that Application Default Credentials (ADC) resolve to: a service-account keyfile, `GOOGLE_CLOUD_PROJECT`, or instance metadata. With plain user ADC, an explicit `token_provider`, or credentials lacking a project, nothing resolves, and the first request raises an error asking for `project`.